**Terse disk-full startup errors in older Claude Code versions**

A full temp volume or a used-up quota gets an explanatory `could not be created` message from Claude Code v2.1.309 onward. Releases older than that passed along the bare error from the operating system and nothing more. Clearing space or redirecting the temp location with `CLAUDE_CODE_TMPDIR` solves the problem whichever text you see. On those earlier versions, the output looked like `ENOSPC: no space left on device, mkdir '/tmp/claude-501'`.